The diagnostics footer of an event-ticketing site, built in Ruby, prints a version string for each cloud platform through which the site calls Claude to write event blurbs. It pulls both strings from constants in the SDK. The footer breaks when the team upgrades for API version `2026-10-21`.

In the Claude API Ruby SDK version that uses `2026-10-21`, two constants are removed: `Anthropic::VertexClient::DEFAULT_VERSION` on the Vertex client and `Anthropic::BedrockClient::DEFAULT_VERSION` on the Bedrock client. Lines like these work only on earlier versions:

```ruby
puts Anthropic::VertexClient::DEFAULT_VERSION
puts Anthropic::BedrockClient::DEFAULT_VERSION
```

As part of the upgrade, search the application code, templates and specs for `DEFAULT_VERSION`, then delete each reference to either constant.